**Worked Example: Testing a New Risk Calibration in the product-legal Plugin**

A product counsel has just finished the cold-start interview of the product-legal plugin from Anthropic's claude-for-legal repository. Her practice profile now contains a risk calibration, learned from her past launch reviews, which defines what P0 (the blocking end) versus FYI means at her company. It is split into three tables:

| Table | Columns | Sample pattern in the template |
|---|---|---|
| Usually blocks | Pattern, why it blocks here, resolution path | Children's data |
| Usually requires work but ships | Pattern, work required, typical timeline | New data collection |
| Usually FYI | Pattern, why it's fine here, caveat | New vendor already on approved list |

Following the interview skill's suggestion for a first task, she runs `/is-this-a-problem`, the fast triage skill, on a product manager's question that she has already answered. The point is to see whether the plugin's answer matches how she calibrated it.

She also reads the profile's Escalation table. In the template, a pattern from "usually blocks" goes to the general counsel (GC). A novel issue absent from the calibration table comes to her first and moves to the GC if it is unclear. A regulatory inquiry tied to a launch goes to the GC immediately.

Suppose the triage answer is more cautious than her own was. According to the skill, a review that feels too cautious, too loose or wrongly framed is usually fixed in the configuration, and the most often tuned settings are the risk calibration tables, the review framework categories and the escalation matrix. She can edit the profile's CLAUDE.md file directly or re-interview in full:

```
/product-legal:cold-start-interview --redo
```

Adding `--check-integrations` in place of `--redo` re-checks what is connected.